**Passing an on-call shift to the next engineer**

An engineer taking over on-call duty starts blind if the last person was too tired to write up the week. What they need is one summary of the shift's pages, customer-support escalations and production deploys. Claude Cowork can produce that summary for the outgoing engineer before they log off. Claude Academy calls this use case the on-call handoff brief, files it under Engineering, and estimates about 10 minutes for it.